Ingrid, a regional sales director, reads her prep on the train on Monday morning and has about ten minutes before her stop. Long research dumps don't get finished.

The weekly-brief command in the partner-built Common Room plugin, in Anthropic's knowledge-work-plugins GitHub repository, sets both a structure and a length for its output. Claude is told to compile everything into a single weekly briefing: a week overview, followed by per-meeting sections sorted by date. The command closes with this instruction:

```
Keep each per-meeting section tight and scannable. Total briefing should be readable in under 10 minutes.
```

Ingrid should get one document rather than a separate file per call. The overview shows her the week as a whole, and date order puts Monday's meeting section ahead of Thursday's. The under-10-minute target applies to the entire briefing, not to each section.